**Spotting mid-run slowdowns in an MCP load test**

A garbage-collection pause or a gradual leak on an MCP server can vanish inside figures averaged over an entire load test. The MCP Inspector can break the run into time buckets so that such events stay visible. Every call is assigned to a bucket by when it completed, buckets with no calls are still listed, and each one reports `startMs`, `endMs` and the counts, rates, latencies and message tallies found in the totals. The buckets appear as the summary's `intervals` array when you pass `--load-interval <sec>`.

```bash
mcpdo @my-server tools/call search query:=mcp --load --load-duration 30 --load-interval 1
```